`pkg.go.dev/github.com/anthropics/anthropic-sdk-go/v2` hosts the package documentation for the Anthropic Go SDK, which gives Go applications access to the Claude API. The source code lives on GitHub in the repository `github.com/anthropics/anthropic-sdk-go`. That repository's issue tracker, at `github.com/anthropics/anthropic-sdk-go/issues`, accepts questions, bug reports and suggestions, and feedback there is welcome.